# How outbound requests leave a Claude apps gateway with `HTTPS_PROXY` set

Setting `HTTPS_PROXY` on a Claude apps gateway does not treat all traffic alike. Outbound requests fall into three groups, and each responds differently to proxy-only egress, the mode (v2.1.277 or later) in which the gateway gives the proxy hostnames without resolving them.

The first group contains `provider: anthropic` upstreams, Workload Identity Federation token exchange, and exports to `telemetry.forward_to`. By default the gateway resolves these names locally, checks the result, and sends a `CONNECT` to the checked IP address through the proxy. One exception applies: a telemetry collector listed in `NO_PROXY` is contacted directly. Under proxy-only egress, the proxy receives the hostname instead.

The second group is traffic to the identity provider (IdP): discovery, JWKS, token, and userinfo requests. These skip the proxy by default. Setting `oidc.use_proxy: true` routes them through it as a `CONNECT` to the checked IP address, or to the hostname if the gateway connects to the IdP by hostname (v2.1.331 or later). Proxy-only egress reverses the default, so the IdP hostname goes to the proxy unless `oidc.use_proxy: false` keeps an internal IdP on a direct path.

The third group covers upstreams on Amazon Bedrock, Claude Platform on AWS, Claude Models on Google Cloud (Anthropic managed), Google Cloud's Agent Platform, and Microsoft Foundry, along with Google group lookups. The gateway already passes their hostnames to the proxy by default, and proxy-only egress leaves that as it is.

Because proxy-only egress ends the gateway's address check on proxied names, enable it only with a proxy whose allowlist is at least as strict as that check.